Kwame's Cowork work was imported to his organization's server, and Claude Desktop told him that one repository's files stayed on his laptop. His organization deploys Claude Desktop with its own model provider and the GitHub connector, which copies repository files into a project.

He has two ways to get the files on the server. If the server offers the repository under **GitHub** in projects, he adds it there. Otherwise, he uploads the files he needs.

A second repository's copies did reach the server, as ordinary files. If Kwame adds that repository on the server too, he should delete those earlier copies from the project. **Sync now**, the button that fetches the newest version of repository files, doesn't update them.